The model that executes a task in Anthropic's computer-use-best-practices demo (anthropics/claude-quickstarts) can be allowed to ask another model for input while it is still generating. This consultation happens on the server side, and the model consulted is whichever one `advisor_model` specifies, which is Opus unless changed. A fresh checkout leaves the capability off, because the toggle behind it, `enable_advisor_tool`, ships with the value `false` and has to be switched on.